A DevOps engineer, Kwame, manages security headers and cookie settings for his company's web servers. A product team plans to run one of its web apps inside Zoom and asks him what has to change on his side.

The Zoom Apps architecture reference in the partner-built Zoom plugin, in Anthropic's knowledge-work-plugins repository, names two requirements among the limitations of Zoom's embedded browser, where a Zoom App's frontend runs. First, the app's Content Security Policy (CSP) must allow these frame ancestors:

```
frame-ancestors zoom.us *.zoom.us
```

Second, the app's cookies require these attributes:

```
SameSite=None; Secure
```

Kwame adds the directive, covering both `zoom.us` and `*.zoom.us`, to the app's CSP, and he sets both attributes on the cookies that the app issues.